A release of a hotel-concierge chatbot passed every check on a developer's machine, then met different traffic ceilings once guests started using it. All stages had been running against the Claude API with one shared set of limits.

Separate Claude Platform workspaces per environment let each stage have limits that suit its job. A workspace is a division of an organization with its own keys and limits.

- **Development:** testing and experimentation with lower rate limits.
- **Staging:** pre-production testing with production-like limits.
- **Production:** live traffic with full rate limits and monitoring.

To set them, open Rate limits in the Claude Console, select the workspace from the **Workspace** dropdown menu, and click **Edit** next to a model. Requests per minute, input tokens per minute and output tokens per minute can be limited. Workspace limits cannot raise the organization's limits, which always apply, and unset limits match the organization's.